While debugging a travel-planning bot on Claude Haiku 4.5, a developer wants to see what the Claude API actually works from after the traveler asks a second question. The bot sends back thinking blocks (Claude's reasoning) and marks cache breakpoints, the points up to which content is cached:

```text
User:      What's the weather in Paris?
Assistant: [thinking 1] [tool_use]
User:      [tool_result, cache breakpoint]
Assistant: [thinking 2] [text]
User:      [text, cache breakpoint]
```

By default, Claude Haiku 4.5 keeps thinking only for the turn in progress. The last message is text rather than a tool result, so both thinking blocks go, and the request is processed like this:

```text
User:      What's the weather in Paris?
Assistant: [tool_use]
User:      [tool_result, cache breakpoint]
Assistant: [text]
User:      [text, cache breakpoint]
```

The cache misses from where `[thinking 1]` stood, because that is the first block removed.